"The Description-Discernment loop" is the third lesson of Teaching AI Fluency, a course on Claude Academy, and it runs 30 minutes. Its subject is how an instructor can teach students the moment-to-moment craft of building cognitive environments in which humans and AI work together effectively. The lesson combines a video, a list of key takeaways, an exercise for drafting a lesson plan, and reflection questions for the instructor.